**Measuring context and reducing it: two separate jobs on the Claude API**

An agent that calls tools adds to its context window with every step, since tool requests, tool results and responses all accumulate there. Two kinds of platform feature respond to this growth. One reports how much space is left, and the other removes material.

Reporting is the role of context awareness, which exists on Claude Sonnet 4.5 and Claude Haiku 4.5 and on no other model. (Claude Sonnet 4.5 is retired on Anthropic-operated platforms; partner-operated platforms follow their own schedules.) For these two models the API writes the total window into each request's system prompt as `<budget:token_budget>200000</budget:token_budget>`. Following every tool call it adds a progress line, for example `<system_warning>Token usage: 35000/200000; 165000 remaining</system_warning>`, which says that 35,000 of 200,000 tokens are spent and 165,000 are free. Both tags come from the API automatically. A developer neither switches them on nor includes them in a request. With this information, Claude Haiku 4.5 can manage a long task against the space that remains instead of guessing.

Reduction takes a different feature. Server-side compaction, in beta for Claude 4.6 and later models and Claude Mythos Preview, is the primary strategy for long conversations. Context editing serves more specialized needs through additional strategies. Tool result clearing clears old tool results in agentic workflows, which suits an agent whose history is crowded with search output or file contents it read many steps ago. Thinking block clearing manages thinking blocks from earlier turns, which matters on models that keep previous thinking blocks in context unless they are cleared.